**`get_final_message()` and its equivalents for streamed thread turns**

In the Python SDK, `stream.get_final_message()` returns the finished response of a turn that you streamed through the message thread helper. That helper wraps message threads, the Claude API beta (`message-threads-2026-08-12`) that holds a conversation on the server for a short time. The accessor in each other SDK is:

```
TypeScript  stream.finalMessage()
Ruby        stream.accumulated_message
C#          thread.LastMessage
Go          thread.LastMessage()
Java        thread.lastMessage()
PHP         $thread->lastMessage()
```